Suppose you want Claude to act as a career counselor in all your planning chats: probing with clarifying questions when you voice doubts, and weighing trade-offs with you when you float an idea. Describing that style in each new conversation is not required. Add it once as project instructions on a Claude Project, and every chat in the Project follows it.